**Does a hold file keep a Claude Code self-hosted session forever?**

*I thought that as long as my host keeps changing the `--hold-idle-file` file, the session never gets released. One got released anyway. Why?*

The hold is capped. `--hold-idle-file` names a file your host keeps changing to hold an idle session on the self-hosted runner, but `--max-hold-min <n>` releases the held session N minutes after it went idle regardless. The default is `1440` minutes. The paired variable is `SELF_HOSTED_RUNNER_MAX_HOLD_MS`, in milliseconds, and the setting requires Claude Code v2.1.311 or later.

Check your value against two special cases. Anything at or below `--release-idle-session-min`, the inactivity time before a session slot is released, holds nothing. And `0` turns the hold off, so it doesn't mean unlimited. Self-hosted environments are in public beta on Team and Enterprise plans.